A brief network failure can leave both sides of a Claude Managed Agents session waiting forever. The session idles on a tool call that needs the client's answer, while the reconnected client sees nothing to answer, since the SSE stream does not replay. The calls at risk are unresolved `agent.tool_use`, `agent.mcp_tool_use` and `agent.custom_tool_use` events. A client avoids this deadlock by opening `GET /v1/sessions/{id}/events/stream`, next fetching `GET /v1/sessions/{id}/events`, and removing duplicates by event ID before continuing. That routine, reconnecting with consolidation, applies to the first connection as well as to each reconnection.